A solutions consultant is quoting a Zoom note-taking bot for an architecture firm. On an earlier job he discovered limits on where and how a tool could run only after the design was finished, and he wants such limits on the table at the start this time.

The `/build-zoom-bot` skill in the partner-built Zoom plugin for Claude, published in Anthropic's `anthropics/knowledge-work-plugins` repository, includes an instruction for that. The last of its four workflow steps tells Claude: "Call out environment and lifecycle constraints early." The three steps before it clarify what the bot must do, route to Zoom's Meeting SDK and RTMS as the core implementation path, and add the REST API and Webhooks when needed.

Although the step is listed fourth, its wording asks for the constraints to be raised early. The consultant runs `/build-zoom-bot` while preparing the quote, before he commits to a design.